A progress update has two forms: the full note that a supported model such as Claude Opus 5.6 writes between tool calls, and the summary that your app reads in the thinking block. The Messages API returns the summary text when `thinking.display` is `"updates"`, a beta setting. Billing follows the full form. Every update is charged as output tokens at its complete length, and the charge is the same whether the app puts the update on screen or never shows it.